Preparing to connect a university's course-scheduling MCP server to Claude, a developer drafts the list of secrets that the deployment needs. He assumed a single key would do.

An MCP tunnel stack on Claude Platform (research preview), meaning the proxy and cloudflared containers inside his network, needs two credentials at runtime:

1. The tunnel token, which authenticates the outbound connection made by cloudflared, the connector.
2. A server certificate signed by a certificate authority (CA) registered on the tunnel. The proxy presents it during the inner TLS handshake, which encrypts traffic between Anthropic's back end and the proxy.

He can supply them in two ways. With programmatic access, a setup component fetches the token and generates the CA and certificate. In manual mode, he copies the token from the Claude Console and creates the certificate himself.